**Two IDs are needed to read a tunnel certificate**

Ilkka, on call for a travel booking site, has a certificate ID copied from an old ticket. He wants to feed it to the team's existing lookup script, but the script asks for a second value.

The script wraps Get Tunnel Certificate, a beta endpoint of the Claude Admin API for MCP tunnels, and this endpoint takes two path parameters, both strings:

- `tunnel_id` is the ID of the Tunnel.
- `certificate_id` is the ID of the Tunnel Certificate.

Both are part of the URL, `GET /v1/organizations/tunnels/{tunnel_id}/certificates/{certificate_id}`, so Ilkka also needs the ID of the tunnel on which the certificate is registered.

This endpoint is deprecated. His team's script keeps working with the `mcp-tunnels-2026-05-19` header and `org:manage_tunnels` scope during the migration window, after which the endpoint will be removed. New integrations should use `/v1/tunnels` on the Claude API.